To get a question answered, a document summarized or data extracted from Box content while working in Claude Code, a user can call on Box AI. The marketplace listing on claude.com says this capability comes through a plugin, describing it as the ability to "use Box AI to answer questions, summarize documents, and extract data". That plugin is Box.